**Did Atlassian's AI lead credit Claude with consistent instruction-following, or am I misremembering?**

You remember it correctly. In Anthropic's case study on Atlassian, Sherif Mansour, Atlassian's Head of AI, is quoted as saying: "The Claude models are better at following complex instructions consistently, especially where quality and trust matter a lot." The remark is Mansour's own assessment, and it refers to the Claude models as a group without naming a version. A longer form of the quote in the same case study also credits the models with "handling larger amounts of context without losing important details." Mansour prefaced that longer statement by saying, "We prioritize reliability in enterprise workflows," and the case study reports that Atlassian put Claude behind the workloads where a wrong answer costs the most.